The **Risk detection** page is where self-hosted Claude Managed Agents reports on a check, which is a review of agents' recent sessions for risks. While a check is in progress, the page displays **Check running**, and that can last several minutes. After the check ends, the page lists one row for each risk and agent, ordered so that high risk comes first.